Budget for about 70 to 80 percent more output tokens, and plan to read the reported diff together with the PR summary, since Claude Fable 5.2's closing summary often failed to mention small edits. Expect work that was never requested too, much of it added tests and documentation. These were the observed results of telling the model that the code is its own, using the ownership sentence:

```text
You are the owner and long-term maintainer of this codebase, and its design is up to you.
```